**Postmortem: prompts that outgrew their target length after a Claude model switch**

*Summary.* A summarization service on the Claude API trimmed each prompt to a target length, using token counts stored when the service ran on `claude-sonnet-4-6`. After the move to `claude-opus-5-6`, the same prompts came out well over the target.

*Cause.* The stored numbers came from an older tokenizer, the component that splits text into tokens. Claude 4.7 and later models, along with Claude Mythos Preview, use a newer one that yields approximately 30 percent more tokens for identical text. Multiplying the old figures by a fixed factor was considered and dropped, since the exact increase depends on the content and on the shape of the workload.

*Fix.* The service now calls the `messages/count_tokens` method before sending, naming the model that will serve the request. The Python SDK call looks like this:

```python
import anthropic

client = anthropic.Anthropic()

response = client.messages.count_tokens(
    model="claude-opus-5-6",
    system="You are a scientist",
    messages=[{"role": "user", "content": "Hello, Claude"}],
)
print(response.json())
```

These sample inputs print `{ "input_tokens": 14 }`, one total for the whole request.

*Follow-up on accuracy.* The trimming logic leaves some slack, because the count is an estimate and the input tokens used at message creation can differ by a small amount. The count can also contain tokens that Anthropic adds automatically for system optimizations. Billing reflects only the developer's content, so those added tokens cost nothing.

*Other uses.* The team plans to reuse the advance count for managing rate limits and costs proactively and for choosing which model receives a request.